JSON messages in the Model Context Protocol

The Model Context Protocol (MCP) uses JSON messages for all communication between its clients and servers. Every message has a type, and each type serves one specific purpose. Some types call a tool, some list the resources that are available, and others send a notification about a system event. Knowing these types is crucial for working with MCP, especially across different transport methods such as the streamable HTTP transport.